**Is a sandbox account with a cleanup job safe for an EFS bucket?**

*I'd like to try Enterprise Frontier Safeguards customer-owned storage in our test AWS account. I think there's a job that wipes resources there, but surely it only matters if the bucket itself gets removed?*

Three things matter: the bucket, its encryption key, and the roles that give Anthropic access. Deleting any one of them makes the bucket stop working for customer-owned storage, the Enterprise Frontier Safeguards (beta) feature that keeps Sealed Safety Data in your own cloud account. A prerequisite for setup is that no automation deletes these resources. Some test accounts do have a cleanup job, so ask the team that manages the account before you create anything in it.